Noor, a platform engineer, corrected a problem with a customer's Google Cloud KMS key and then waited overnight for the setup to recover. In the morning the EU region still showed `failed`.

Waiting doesn't help in that state. In the Claude API's Google-managed data controls for Claude on Google Cloud's Agent Platform, a `failed` status under `cmek` (the customer-managed encryption key control) means the region stopped retrying validation before the configured key passed. The status has an `error` string that says why the region cannot use the key.

To restart validation, Noor sends the region a key again. It can be the same key, so she doesn't need a new one. She then watches the status through `GET /v1/user_profiles/{user_profile_id}/providers/google/data_controls`, a beta endpoint that requires `google-managed-data-controls-2026-09-01` in the `anthropic-beta` header.